A retired bus driver has decided to let Claude help him keep track of his grandchildren's birthdays and his daily walking habit. He found the plugin he wants but has never used its service before, so he has no login, and he is unsure what to click first.

The plugin is Beckett, listed in the Claude marketplace, which keeps self-organizing notes along with tasks, reminders, a calendar, birthdays, habits and more. Its listing gives the starting steps. He opens the Beckett plugin's Connectors tab and selects Connect. He is then able to sign in or create an account. Since he has never had a Beckett account, he takes the second option and creates one; someone who already uses Beckett would sign in instead. According to Beckett's listing, Claude can find and update any of the information kept there, including the birthdays and habits he wants to track.